**Q: I run enablement for our Claude Enterprise rollout, and I'm worried that a user will tidy up their list and delete a company skill. Should I warn people not to?**

A warning isn't necessary, because individual users cannot delete provisioned skills. In a Claude Team or Enterprise organization, only owners can add or remove organization-wide skills. What a user can do is toggle a provisioned skill off for their own use in Customize > Skills. If a skill needs to go away for everyone, an owner removes it with "Remove from library" on the "Inventory" tab in Organization settings > Plugins & skills.